Where should debugging begin if a tunneled request never gets an answer from your MCP server? Begin with whether your stack has connected outbound to the tunnel edge. With that ruled out, ask whether Anthropic completes its inner TLS handshake with your proxy. Only then turn to how the proxy routes to the upstream MCP server and validates that server's IP address. These are the three failure layers of an MCP tunnel on Claude Platform, a research preview feature, in the order for diagnosing them.